"Description and Discernment for Your Practice" is a 9-minute video in the Description and Discernment lesson of the Claude Academy course "AI Fluency for Creative Work". Its subject is the viewer's own creative practice. The video looks at that practice through the inner loop of Description and Discernment, in which a creator articulates what they do, how they do it, and how they work, and then builds explicit standards from that articulation to evaluate work against.